**One `~/.claude` configuration for two entry points in VS Code**

An engineer who switches between a panel in the editor and the command line might expect two Claude Code configurations to maintain. In VS Code attached to a development container (dev container) there is only one, because both entry points run within the container and read the same `~/.claude`. Those entry points are the `claude` command typed in the integrated terminal and the Claude Code extension panel, and you can pick either one.